`download_all_files` is a Python function from the Claude Cookbook's own `file_utils` module, not part of the Anthropic SDK. The notebook "Claude Skills for financial applications" (published October 15, 2025) calls it at the end of its `create_skills_message` helper to save the files that a Skills request generated. It receives the Anthropic client, the API response, an output directory and a filename prefix. The helper then hands back the tuple `(response, results)`.

```python
from file_utils import download_all_files

# last lines of create_skills_message(client, prompt, skills, prefix="", show_token_usage=True)
results = download_all_files(client, response, output_dir=str(OUTPUT_DIR), prefix=prefix)
return response, results
```